Two requests landed on Marcus's desk in the same week. Members of the Model Context Protocol (MCP) Working Group he leads want to take on an adjacent area nobody assigned them, and a regular attendee wants to become a full member. Marcus was ready to approve both himself.

The example authority table in SEP-2149, a Final process proposal created 2025-01-15, gives neither decision to the Lead acting alone. Scope expansion requires Core Maintainer approval, so the group cannot simply start owning the new area. WG Member approval, meaning admitting someone as a Working Group (WG) Member, is handled by WG Member sponsors.

If his charter adopts these example rows, Marcus takes the scope request to the Core Maintainers and routes the membership request through sponsors. The rows are an example, and each Working Group records its own authority levels in its charter's "Authority & Decision Rights" section.